**My prompt tells the agent to save a file. Is it enough that the turn finished without errors, or should I check?**

Check the disk. The Claude Cookbook vulnerability detection agent (April 22, 2026, Python Claude Agent SDK, `claude-opus-4-7`) does so after its interview turn, the turn in which the agent is told to write the refined threat model. `TARGET_DIR` is the `pathlib.Path` of the folder being assessed:

```python
tm_path = TARGET_DIR / "THREAT_MODEL.md"
if not tm_path.exists():
    raise RuntimeError("interview agent did not write THREAT_MODEL.md; check the trace above")
threat_model = tm_path.read_text()
```

A missing file stops the notebook with a `RuntimeError` that points to the printed tool-call trace. When the file exists, `read_text()` loads it. The recipe also removes any earlier copy before the session starts, using `unlink(missing_ok=True)` on the same path.